An internal dashboard at a game studio shows the state of bulk jobs that translate item descriptions. The developer is about to build a database table to count how many translations worked and how many failed.

The Message Batches API already keeps such a tally. A Message Batch object includes a `request_counts` field, which counts its requests under five keys: `processing`, `succeeded`, `errored`, `canceled` and `expired`. When a batch with two requests is first created, the response contains:

```json
"request_counts": {
  "processing": 2,
  "succeeded": 0,
  "errored": 0,
  "canceled": 0,
  "expired": 0
}
```

Both requests start under `processing`, and the other four counts are 0. Those four keys name outcomes for individual requests. The dashboard can retrieve the batch by its `id`, in Python with `client.messages.batches.retrieve(MESSAGE_BATCH_ID)`, and display the counts it returns.